**Runbook: vetting a hillclimb round that looks too good**

Use this procedure when a variant (one revision under test) in a hillclimb eval jumps far ahead of the baseline. Field names refer to the `hillclimb/v2` `state.json`, which the renderer turns into `report.html`.

**Step 1: check whether the gain is significant.** Open `Variant.paired`, choose the split, then the metric id. The `PairedDelta` there compares the variant with the baseline case by case.

```json
"paired": {
  "test": {
    "accuracy": { "mean": 0.04, "ci_lo": -0.02, "ci_hi": 0.1, "n": 50, "significant": false }
  }
}
```

The renderer heat-tints a cell only according to `.significant`. This delta is within noise, so the cell is neutral, while the figures stay available for audit.

**Step 2: read the change.** The markdown `change_rationale` appears above the diffs. Inspect `diffs.incremental`, taken from `change.patch`, for the step from the previous variant, and `diffs.cumulative`, recomputed from snapshots, for everything since the baseline. Each is an array of `{ rel_path: string, unified_diff: string }`.

**Step 3: surface the evidence you need.** If the columns hide something relevant, write `perf_fields` entries (`{ id, label?, unit? }`) or `metrics` into `.claude/hillclimb/<flow>/_state.json`. The built-in adapter passes both through when they are present, so no custom adapter is required.

**Step 4: flag unresolved doubts.** A variant can carry a `suspicious` object with a `note` string:

```json
"suspicious": { "note": "Prompt edit echoes wording from eval cases." }
```

With that field present, the renderer shows a WARNING badge and a tooltip for the variant.